# Missing skills, commands or agents from a repository in Claude Code

A repository can contain skills, commands and agents that never show up in your Claude Code session. One explanation is workspace trust, since Claude Code declines to load them from a repository that hasn't been trusted so far. The notice that confirms this cause reads `Skills, commands and agents from ... were not loaded: that repository isn't trusted yet`. It applies to the CLI, the Desktop app and cloud sessions, which all wrap the same CLI.